**`ui.render` for panes in a Claude Code mod**

`ui.render`, with the filter `{ component: 'Pane' }`, is the event that a Claude Code mod handles to draw the content of a pane, the area it opens with `$.ui.open`. The handler compares `e.requestId` with the `id` it gave to `$.ui.open` and passes other panes on with `next(e)`. It gets the elements from `$.ui.resolve(e)` and returns one. In JavaScript:

```javascript
on('ui.render', { component: 'Pane' }, async ($, e, next) => {
  if (e.requestId !== 'gallery') return next(e)
  const { Box, Text, Button, Input, Select, Link, Markdown, Code, Raster, Svg } = $.ui.resolve(e)
  return Text({ children: ['Plain text'] })
})
```